A developer calling Claude through a Google Cloud project, on the offering named Claude Models on Google Cloud (Anthropic managed), proves identity with a Google-issued credential on each call. That credential is an OAuth 2.0 access token from Google with the scope `https://www.googleapis.com/auth/cloud-platform`. The place to put it in the HTTP request is an `Authorization: Bearer` header.